**Why won't the storage destination delete? I only pointed one Enterprise Frontier Safeguards workspace at it.**

One workspace is enough. With Enterprise Frontier Safeguards (EFS, in beta) on Claude Platform on AWS, a bucket becomes tied to your organization as soon as any workspace uses it, and from that point you can't delete its storage destination. Treat the tie as permanent, and plan to use the bucket with one Anthropic organization only.

The tie doesn't lock the workspace to that bucket forever. You can change or stop using the bucket, but stopping takes the workspace off EFS, and moving **Safety Case and Transcript storage** to another bucket means asking your Anthropic account team first.